Effort on Claude Fable 5.2 sets how much the model thinks, how many tool calls it makes, how long a turn takes, and how many tokens it uses. It has little effect on the length of the assistant turn response. Moving between levels such as `low` and `high` is therefore a poor way to shorten or lengthen replies. Use prompting to change reply length and tone.